Department-Level Enablement is a part of the structured training program for Claude Enterprise. It consists of targeted sessions built around each team's actual workflows, with an executive sponsor who signals leadership support. Organizers partner with team leads to identify high-value use cases and provide ready-to-use prompt templates. A follow-up is scheduled 2–4 weeks later to address the questions that come out of real usage.